**The Issuers tab on the Workload identity page**

The **Issuers** tab of the Workload identity page in the Claude Console (`platform.claude.com/keys/workload-identity`) is where you register an OIDC issuer if your organization doesn't have one. The issuer stands for the identity provider that your tunnel stack presents tokens from, such as a Kubernetes cluster, AWS IAM, Google Cloud, or GitHub Actions. Programmatic access for MCP tunnels on Claude Platform (research preview) cannot be turned on without a registered issuer.